A web designer at an agency previewed a page in Claude Desktop's Code tab. The local development server loaded, but a preview page on an outside host no longer did. The agency's administrator had switched off the app's own browser and kept a short list of permitted hosts.

That combination gained a new effect in Claude Desktop v6.6395.0 (2026-11-17). While `builtinBrowserEnabled` was off, a `coworkEgressAllowedHosts` list other than `*` limited Code-tab preview pages to the listed hosts and loopback addresses, meaning the machine itself. Even an empty list counted, leaving only loopback addresses. An unset list imposed no such limit.

To restore the preview, the administrator could add the missing host to `coworkEgressAllowedHosts`. Emptying the list would not have helped, because empty and unset behaved differently.